**Can I reuse my "two misses and stop" rule from prompt tuning for effort levels and model choice too? One rule for the whole Claude cost search would be simpler.**

No, each lever in an eval-driven cost-reduction search stops on its own signal. Here the incumbent is the current best option, and the noise band is the eval's run-to-run variation.

- **Prompt rounds** end when two consecutive variants fail to beat the incumbent beyond the noise band, or at the cap of about 3-4 rounds per model.
- **Effort cuts** stop inside the noise band, because each step down saves less while variance grows.
- **The model×effort walk**, which probes cells (model and effort pairs), ends when no unprobed cell projects cheaper than the incumbent and the extension trigger is quiet.